Overnight, a bookstore's restocking job on Claude Managed Agents failed, and the server paused the deployment. In the morning a developer corrects the file, tries to sync it with an up-to-date CLI, and gets refused even though no person pressed pause.

From `ant` 2.18.0, the Anthropic CLI's `ant apply` refuses a deployment that was paused or unpaused since its last apply. This holds even when the server did the pausing after a failed run. That apply needs `--force`.

Before adding the flag, the developer checks that nobody made other changes to the resources. Then he runs:

```sh
ant apply --force deployments/restock.md
```

The check is repeated each time this refusal occurs. A coding agent working for him never adds `--force` on its own: it has him do the check and adds the flag only once he says go ahead.